**Q: We have two installs behind one Claude Enterprise MCP tunnel. One has a connect token expiring soon, yet claude.ai shows no warning. Why?**

The tunnel's page warns 30 days before the *last* valid connect token or certificate authority (CA) expires. While your other install's token lasts longer, the page stays quiet about the one that is running out, and the same holds for CAs.

Two more gaps are worth knowing. The warning never covers the server certificate. It also arrives too late for the **Your own CA** option, where the CA must be replaced more than 90 days early. Read the expiry date of each token on the tunnel's page and set a reminder per credential instead of waiting for the warning.